The activity log that Amara built for her accounting team has gaps: some built-in tool calls appear with no result beside them. Her handler looks only for `agent.tool_result`.

In Claude Managed Agents on Amazon Bedrock, the result of a built-in tool call can be a `user.tool_result` event or an `agent.tool_result` event. A handler that matches just one name can miss results, so Amara should handle both. The rule holds on all four endpoints that read events, at session level and at thread level:

```
GET /anthropic/v1/sessions/{session_id}/events
GET /anthropic/v1/sessions/{session_id}/events/stream
GET /anthropic/v1/sessions/{session_id}/threads/{thread_id}/events
GET /anthropic/v1/sessions/{session_id}/threads/{thread_id}/stream
```

Adding `user.tool_result` to the same branch of her code covers both forms, whether she lists past events or streams them.